**Misapplied theorems and divergent sums in competition proofs**

An infinite sum that a proof claims to have "bounded" using a regularized value actually diverges if there is a pole at the boundary, so the boundary has to be inspected. Likewise, a cited theorem needs its hypotheses confirmed afresh, since a function "continuous on [0,1]" has not been shown "continuous on ℝ". Anthropic's math-olympiad plugin has its adversarial verifier agents run both checks. The math-olympiad skill lists the boundary check as pattern #6 and the from-scratch hypothesis check as pattern #5.